**Seeing Claude calls next to the rest of a request's timeline**

Diego runs reliability for a food delivery backend. His dashboards show database and cache timings for each order, but calls to Claude appear only because someone wrapped them in hand-written timing code.

Version 0.6.0 of the Anthropic Foundry SDK for TypeScript, released on 2026-10-14, added native OpenTelemetry tracing to the client. A span is the record of one operation within a trace, and a tracer provider is what creates spans. If the app registers a global tracer provider, the SDK creates spans with it after the upgrade, and they are exported with the rest of the app's traces. Requests also get trace context headers from the global propagator.

Diego's app already registers a global provider, so upgrading is his step. To turn tracing off, he can pass `openTelemetry: false` to the client or set `ANTHROPIC_OPEN_TELEMETRY=false`.